"Sensitive action" is the term a Claude Console organization applies to an Admin API request with any of three effects: changing who has access, weakening the organization's protections, or moving its data. The credential to send with these requests is an access token that has the `org:admin` scope. Because that token is short-lived, a leaked copy can do only limited harm. One sensitive action uses a different scope: `POST /v1/user_profiles/{user_profile_id}/providers/google/data_controls` needs a token with `user:developer` or `workspace:developer` instead of `org:admin`.